**We generated brand guidelines with the Brand Voice plugin a while ago and want to regenerate them. My understanding is that the old version is kept as a dated copy. Is that right?**

Yes. Before saving, the guideline-generation skill in Tribe AI's Brand Voice plugin has Claude check whether guidelines already exist at `.claude/brand-voice-guidelines.md` in your working folder. If a file is there, Claude is instructed to archive it by renaming it in the same directory with this pattern, filled in with today's date:

```
brand-voice-guidelines-YYYY-MM-DD.md
```

Only after that rename does the skill have Claude save the new guidelines to `.claude/brand-voice-guidelines.md`.